A parser at a car-wash franchise builds a history of where Claude telemetry has been sent. It extracts the path from each destination address to label the entry. Entries from early December 2026 get labels, while later ones come out empty.

The parser reads the Activity Feed of the Compliance API, and the recorded value changed on December 16, 2026. From then on, `platform_telemetry_destination_created` and `platform_telemetry_destination_updated` activities recorded only the scheme, host, and any port of each destination URL, such as `https://collector.example.com`. Activities recorded before the change kept the whole URL.

One feed can therefore hold both forms. The developer has the parser label entries by scheme, host, and port, which both forms contain, and treats the path as optional detail found only on older activities.